The relay server behind an astronomy club's observing planner gets recycled by its host at unpredictable moments. Its developer stores the position of the last text fragment received, hoping to say "resume from here" on the next connection.

Claude Managed Agents (beta) offers no such resume for live previews, the `event_delta` fragments requested with `event_deltas[]`. Deltas are delivered only to the connection that opted in, and only while that connection is open. The rule is identical for the session-level stream (`GET /v1/sessions/{id}/events/stream`) and for each thread stream (`GET /v1/sessions/{sid}/threads/{tid}/stream`). Reconnecting replays nothing, and missed deltas cannot be re-requested, so the stored position has no use.

The finished text is recoverable. After a drop, open a new stream, fetch `GET /v1/sessions/{id}/events`, and dedupe by event ID. The history returns any buffered events, such as a complete `agent.message`, that were emitted during the gap.